**Exact strings: why near matches fail in a federated token exchange**

Anthropic's Workload Identity Federation (WIF) accepts a JWT, called the assertion, only when its contents agree with a registered issuer and a federation rule. Several of those comparisons are literal, and a value that looks right to a person can still be denied.

The issuer comparison tolerates no difference at all. The JWT's `iss` claim must equal the registered `issuer_url` exactly, so a trailing slash or a different scheme produces `401 authentication_error`. This command prints the claim for a byte-for-byte comparison:

```bash
jq -rR 'split(".")[1] | gsub("-";"+") | gsub("_";"/") | @base64d | fromjson | .iss' <<< "$JWT"
```

A JWT that passes verification must then satisfy the rule's `match` block. `subject_prefix` is case-sensitive: a rule written as `repo:acme-corp/*` does not accept a `sub` that begins `repo:Acme-Corp/`. The `audience` matcher needs an exact element match in `aud`. The way to find the discrepancy is to decode the JWT and compare it with the rule claim by claim.

The rule identifier can also be wrong. One `401 authentication_error` covers a `federation_rule_id` that does not exist, one that is archived, and one that the JWT is not authorized for. Merging these cases prevents enumeration. The Claude Console is the place to confirm the ID and to see that the rule has not been archived.

None of these denials can be told apart from the response. Each returns the fixed message `Authentication failed`, because an error that revealed the failed check would let a caller probe rule configuration.